PowerPoint, Google Slides, PDF, MP4 and HTML are among the common file types available for downloading content made with Claude, and Anthropic notes that there are more. A user who prefers to keep going in a tool they already use can send visuals, slides, dashboards and animations to it. Both the download and the hand-off are options in Claude Artifacts.